# Choosing a plugin source for a Claude Code marketplace entry

Every plugin entry in a Claude Code `marketplace.json` has a `source` that tells Claude Code where to fetch that one plugin. The value is either a relative path string or an object whose inner `source` key names the type:

```json
"source": { "source": "github", "repo": "your-org/formatter" }
```

Seven types exist: relative path, `github`, `url`, `git-subdir`, `npm`, `archive`, and `command`. Pick one according to where the plugin's files live.

| Where the plugin lives | Type | Fields |
| :- | :- | :- |
| A subdirectory of the marketplace repository itself | Relative path | the string itself |
| A GitHub repository | `github` | `repo` (as `owner/repo`), `ref`, `sha` |
| Any git repository addressed by URL | `url` | `url`, `ref`, `sha` |
| One subdirectory of a different git repository | `git-subdir` | `url`, `path`, `ref`, `sha` |
| An npm registry package or tarball link | `npm` | `package`, `version`, `registry` |
| A zip archive served over HTTPS | `archive` | `url`, `sha256` |
| A directory that a program locates on the user's machine | `command` | `command`, `timeout`, `mode` |

The two subdirectory cases are easy to confuse. The test is which repository holds the folder: your marketplace's own repository calls for a relative path, and any other repository calls for `git-subdir`, which Claude Code fetches with a sparse checkout.

With `npm`, Claude Code downloads the package through your npm client and unpacks it without running install scripts, so a plugin cannot rely on such a script to prepare its files. With `command`, Claude Code runs the command on the user's machine and takes the directory that it prints as the plugin.